Running on a user's own machine, next to local tools and code and behind the user's network, was something Anthropic described on September 17, 2026 as coming very soon rather than as already shipped. On that date the cloud was where the work took place. The statement concerned threads, the working sessions inside the redesigned Claude projects released that day as a beta in Claude Code.